**Manager asked me to prove that our Claude API responses got faster. How should I measure that?**

The Claude Platform Reduce Latency page explains how to measure latency, which is the delay you're trying to quantify. It also lists ways to bring latency down, so it serves for both the measurement and the next round of improvements.

The URL sits under the `test-and-evaluate/strengthen-guardrails` path:

```bash
curl https://platform.claude.com/docs/en/test-and-evaluate/strengthen-guardrails/reduce-latency.md
```

If part of your work involved switching models, the Models Overview page at `https://platform.claude.com/docs/en/about-claude/models/overview.md` gives comparative latency for all Claude models.